**General Legal and Its Connector for Claude**

General Legal is a law firm with a listing in the Claude marketplace. In that listing the firm describes itself as one that "combines world-class attorneys with AI-native execution." The description is the firm's own claim, and it names two parts of the service: the attorneys and a way of carrying out the work that is built around AI.

The product on offer is the General Legal connector, an integration that links Claude to the firm's service. Its purpose is contract review by an attorney. A user submits a contract, answers the questions that the attorneys raise, and receives a redlined document, meaning a version in which proposed changes are marked against the original text. All three steps take place without leaving Claude.

General Legal presents the connector as a new route to its existing lawyers. According to the firm, users can kick off new legal projects from the conversations and workflows they are already in, while drawing on what it calls "the same elite counsel." The unit of work is the matter, a single legal project handled with the firm. General Legal names four things that a user does through Claude:

1. Open matters.
2. Ask questions.
3. Respond to the attorney's comments.
4. Download the redlined document.

The exchange therefore runs in both directions. Contracts, questions and replies go from the user to the firm, and attorney questions, comments and redlines come back, with Claude as the place where the user handles each of them.